**Sorting exercise: whose task is it on an MCP tunnel?**

MCP tunnels on Claude Platform (research preview) connect a workspace to private Model Context Protocol servers through a proxy that runs in the customer's network. Security work is split under a shared responsibility model. Mark each task below as Anthropic's or the organization's.

- A. Renewing the server certificate ahead of its expiry
- B. Validating the CA certificate before a connection to the proxy
- C. Setting up OAuth on every MCP server
- D. Controlling access to the tunnel
- E. Complying with Cloudflare's acceptable-use policy
- F. Limiting network access for the proxy and the MCP servers
- G. Keeping Claude's requests to tunnels that the organization owns
- H. Raising the alarm about a suspected breach
- I. Following the deployment guidance
- J. Answering for content and traffic that transit the tunnel

**Answers**

Anthropic handles B, D and G. The organization handles A, C, E, F, H, I and J.

Two pairs tend to get mixed up. A and B both concern certificates, yet they fall on opposite sides: Anthropic checks the CA certificate before it connects, while the organization manages the server certificate and must renew it in time. C and D both concern access: Anthropic controls access to the tunnel, while OAuth on each server behind it is configured by the organization.

E is broader than its wording. The organization must comply with all applicable third-party acceptable-use policies, of which Cloudflare's is one. For H, the direction matters: the organization notifies Anthropic when it suspects a breach.